**Q: My terminal has `ANTHROPIC_BASE_URL` and an API key exported for client calls. Those only affect my client, so I can restart the Compose stack from there, correct?**

They can reach the server too. When you restart self-hosted Claude Managed Agents on Docker Compose after a full disk, Compose passes the values of those variables to your server, and the server then uses them for its model calls. Clear all three in the terminal where you run Compose commands:

```bash
unset ANTHROPIC_BASE_URL ANTHROPIC_API_KEY ANTHROPIC_AUTH_TOKEN
```

Do this before `docker compose restart postgres` and `docker compose up -d`, and do it in that same terminal.